**Q: In lesson 5 of Anthropic's prompt evaluations course, there's a separate promptfoo command for looking at results after the run, right?**

Yes. In "Promptfoo for evals: an introduction", lesson 5 of the prompt evaluations course in the anthropics/courses GitHub repository, running the evaluation and viewing its results use two different commands. You run the evaluation with `promptfoo eval`, after setting the `ANTHROPIC_API_KEY` environment variable. Afterwards, you can view the results with `promptfoo view`. The sequence looks like this:

```
promptfoo eval
promptfoo view
```

The lesson's README, in the folder `prompt_evaluations/05_prompt_foo_code_graded_animals`, gives `promptfoo view` as the step that follows the evaluation, so run it once `promptfoo eval` has produced results to look at.